An observability engineer logs the output of a TypeScript agent that runs three helpers at once and sometimes continues one of them later. She needs a stable key to group each helper's messages with its task records, and has been inventing her own counters.

In the Claude Agent SDK, these helpers are subagents. With TypeScript Agent SDK v0.3.292 or later, each assistant and user message that a subagent produces carries `agent_id`. Its value is the `task_id` of that subagent's task events, such as `task_started`. The `agent_id` stays the same when the subagent is resumed, so continued work lands under the same key. Inside the loop over `query()` messages:

```typescript
const msg = message as any;
if (msg.parent_tool_use_id) {
  if (msg.agent_id) {
    console.log(`  agent_id: ${msg.agent_id}`);
  }
}
```

The outer check on `parent_tool_use_id` selects messages from within a subagent's context.